An agent, an environment and a vault are each described by a file in the Sentry triage Managed Agents quickstart, so that the `ant` CLI's `ant apply` command can create them. In that order, the files are `agents/sentry-triage.md`, `environments/sentry-triage.yaml` and `vaults/sentry-triage.yaml`. One script ties the steps together: it saves the slugs, applies the files, adds an OAuth credential when the vault lacks one, and brings the deployment into sync when run again. Its path is `agents/setup.sh`.